Kofi, a freelance developer, logs the notification that arrives when his Claude agent finishes working and finds almost nothing in it. The agent's answer is missing, and he wonders whether something was cut off.

Nothing was. Anthropic's `session.status_idled` webhook for Managed Agents is deliberately thin, with a payload of just `{type, id}`. The setup guide for the Linear × Claude Managed Agents quickstart calls it "a doorbell, not a delivery". The handler always follows up with two calls that use the session ID:

```
sessions.retrieve(id)       // to get the metadata
sessions.events.list(id)    // to get the output
```

The guide sums up the design as "Push the signal, pull the data." It gives two benefits: retries stay cheap, and the data is never stale. Kofi's handler should read the `id` from the notification and then fetch the agent's answer itself.